**The final re-run and the money held for it**

The final re-run produces the numbers a measured Claude API latency search reports, and budget is held back for it: one fresh full pass over the eval plus two rounds of removing each kept change once. The rest of the plan is cut before this reserve. If the budget cannot reach a final re-run at all, the user is told at the start, and the report gives directions with rough sizes, separating solid findings from hints and stating what settling each would cost.